# Troubleshooting an app that Claude built as an artifact

These entries apply to artifacts, the interactive apps that Claude creates directly in a conversation.

**The design looks generic.**
Check whether your request described a look at all. Telling Claude what aesthetic you want makes a dramatic difference to sophisticated designs. State a standard and name the details that matter to you, such as typography, spacing and hierarchy.

**One element is wrong and it is awkward to describe.**
Take a screenshot of the artifact, circle the element, and upload the image to Claude. A short instruction such as "This part. Fix this." is enough to point at it.

**The app only displays content and never reasons about it.**
An artifact is able to call Claude itself, which lets it examine the items you saved, tailor suggestions to you, write custom text or respond to your actions. Ask for the capability in a follow-up message with wording like "have the app call Claude" or "embed AI in the app."

**Everything works, but it feels like a prototype.**
Motion and small personal touches are what separate a prototype from a tool you want to use. Request an intro animation, hover effects or a setup screen that tailors the experience. For example, ask Claude for a first-time setup that collects your name and birthday, puts the name in the header and shows your calculated age somewhere subtle.